**Q: After an operation in a slash command fails, shouldn't the message just tell the user to run it again straight away?**

Not in the recovery-guidance template of the plugin-dev plugin's command-development skill (`documentation-patterns.md`, in Anthropic's claude-plugins-official repository), where retrying is the last step. The template for Claude Code slash commands first warns that changes may be partially applied, that the system may be in an inconsistent state and that manual intervention may be needed. It then has the user check the operation logs, verify system state, roll back if needed and fix the underlying issue before retrying:

```markdown
  RECOVERY STEPS:
  1. Check operation logs: cat /tmp/operation.log
  2. Verify system state: /check-state
  3. If needed, rollback: /rollback-operation
  4. Fix underlying issue
  5. Retry operation: /retry-operation
```